**I need to clear a plugin's settings for about a dozen RBAC Groups. I normally fire these off in parallel. Any reason not to here?**

Yes: send them sequentially. In the Claude Plugins API, available to Claude Enterprise organizations without HIPAA readiness enabled, each call to Remove Plugin Installation Setting (`DELETE /v1/organizations/plugins/{plugin_id}/installation_settings/{target}`) counts as one of that Plugin's installation-setting writes, and all of those writes should go one at a time. When several reach the server for the same Plugin at once, it processes them one after another and can answer some with `503` and `x-should-retry: true` without applying them. Loop over the groups and wait for each response before sending the next. If you do get that `503`, pause a second or two and resend; a `404` on the repeat means the setting is already removed.